A usage dashboard built by Fiona shows attendees with stays sixty times longer than the meeting itself. The cause is a unit mismatch that the Zoom plugin's minutes-calculation guide points out: the Zoom Reports API returns two fields named `duration` that are measured differently.

In the participant report, `/report/meetings/{id}/participants`, each person's `duration` is in seconds, so it must be divided by 60 to give minutes. In the meeting report, `/report/meetings/{id}`, `duration` is already in minutes, and the guide uses it directly as host minutes, the Meeting SDK billing unit based on meeting length. The guide's code, where `p` is a participant and `meeting` the meeting response:

```javascript
const duration = p.duration; // Already in seconds
// durationMinutes: Math.round(duration / 60 * 100) / 100
// hostMinutes: meeting.data.duration
```

Fiona converts only the participant values.